**Why the token must stay read-only**

An agent that runs every GitHub tool without asking first should hold a token that cannot write. For that reason the credential to create is a fine-grained personal access token limited to Contents: read and Pull requests: read, granted on the repositories the user wants covered. This is the instruction, and the warning, that the README of Anthropic's Daily brief quickstart gives for the GitHub side of its Slack and pull request briefing agent.